The per-case `grade` values in an eval's raw rows are the basis for the headline number reported about a Claude API prompt, model or configuration. Compute that number from them yourself and do not trust an aggregate field. Two kinds of mixup make this necessary: confusing a mean with a sum, and confusing per-rep figures (one per repeated run) with per-case figures. Either one can produce a phantom breakthrough.